# Recipe: a two-step triage run with the Python Agent SDK

**Goal.** Investigate a failing test in one `query()` call, then ask for a structured verdict in a second call that carries on the same conversation.

```python
import asyncio
from claude_agent_sdk import query, ClaudeAgentOptions


async def main():
    investigate = ClaudeAgentOptions(
        system_prompt={"type": "file", "path": "prompts/triage.md"},
        mcp_servers="config/mcp.json",
        strict_mcp_config=True,
    )
    async for message in query(prompt="Find out why test_login fails", options=investigate):
        print(message)

    verdict = ClaudeAgentOptions(
        system_prompt={"type": "file", "path": "prompts/triage.md"},
        mcp_servers="config/mcp.json",
        strict_mcp_config=True,
        continue_conversation=True,
        output_format={
            "type": "json_schema",
            "schema": {
                "type": "object",
                "properties": {"cause": {"type": "string"}},
            },
        },
    )
    async for message in query(prompt="Report the cause", options=verdict):
        print(message)


asyncio.run(main())
```

**The prompt.** The triage instructions are long, so the `"file"` form of `system_prompt` loads them from disk. A string would serve for a short custom prompt. `{"type": "custom", "prompt": "..."}` is the custom form that can also set `"snapshot"`, and `{"type": "preset", "preset": "claude_code"}` uses Claude Code's system prompt with an optional `"append"`. The default is `None`.

**The servers.** `mcp_servers` is given a config file path here, though a dict of MCP server configurations works too. With `strict_mcp_config=True`, the equivalent of the CLI's `--strict-mcp-config`, those servers are used while project `.mcp.json`, user settings, plugin-provided MCP servers, and claude.ai connectors are ignored. The option is off by default.

**The follow-up.** `continue_conversation=True` (default `False`) continues the most recent conversation. To return to a specific session instead, pass its ID to `resume`, which defaults to `None`.

**The verdict.** `output_format`, unset by default, defines the format for structured responses. This run uses the `"json_schema"` type with a schema of one string property.